Armando Salazar routes his company's Claude traffic through an in-house gateway, set with a custom `ANTHROPIC_BASE_URL`. The gateway accepts requests only up to 200K tokens, and he wonders how long sessions will behave after upgrading.

Claude Code 2.1.285 changed sessions behind a custom `ANTHROPIC_BASE_URL` to use the 1M context window of models that have one: Opus 4.7+, Sonnet 5+ and Fable. The context window is how much text a session can hold at once, so on those models a session can grow past what his gateway accepts.

For gateways that stop at 200K, the release says to run:

```
/autocompact 200k
```

Armando runs that in his sessions so they stay within the gateway's limit.